Cloud scheduled tasks, which used to go by the name routines, can be created, changed, listed, and run without leaving a Claude Code session. Claude guides the setup through conversation, and it can answer questions about how a task's recent runs went. The entry point is `/schedule`, which takes an optional description after its name. `/routines` is an alias that leads to the same command.